A veterinary clinic chain has merged two internal staff assistants, and one Amazon S3 bucket no longer needs to receive Claude's safety data. The engineer's checklist starts with revoking permissions, since that feels like the cleanest cut.

That step belongs at the end. The bucket is customer-owned storage for Enterprise Frontier Safeguards (EFS), a beta feature of Claude Platform, and the Admin API procedure for ending its use has four steps in a fixed order:

1. Detach the bucket from every workspace that uses it.
2. Keep the bucket while it drains.
3. Delete its External Storage, which is Anthropic's record of the bucket.
4. Remove Anthropic's access.

A detach doesn't take effect right away, and Anthropic's access has to stay in place until the delete in step 3 finishes. If the External Storage can't be deleted, the engineer talks to the Anthropic account team before attempting step 4.